Following a colleague's tip, a mobile developer tries to spin off a helper that remembers the whole Claude Code conversation. The command his colleague uses isn't available for him, and the command he does have behaves differently on his colleague's laptop.

The difference comes from agent view. The helper he wants is a fork, a subagent that inherits the entire conversation so far, and the command that starts it depends on that setting:

- When agent view is turned off, `/subtask` isn't available and `/fork` starts the forked subagent instead.
- Otherwise, `/subtask` followed by a task starts the fork, and `/fork` copies the whole session into a new background session.

His missing `/subtask` fits the first case, so with agent view turned off he uses `/fork` to get the forked subagent. His colleague, who hasn't turned agent view off, gets a new background session from that same command.